**Scopes requested by `sentry-login`**

`sentry-login`, the helper that stores the vault's Sentry OAuth credential in the sentry-autofix quickstart for Claude Managed Agents, requests three of the five scopes the server offers: `org:read`, `project:write`, and `event:write`. It refuses to store a token that reports a scope outside those three. On Sentry's approval screen for this credential, leave only **Inspect Issues & Events** and **Seer** checked.